**Briefing: the "How we Claude Code" workshop at Code w/ Claude 2026 San Francisco**

*Event.* Code w/ Claude is Anthropic's developer conference. Its 2026 San Francisco program included a session titled "How we Claude Code", which was listed as a workshop.

*Schedule and speaker.* The workshop was scheduled for May 7, 2026, in San Francisco, USA, from 10:00AM to 10:45AM, a slot of 45 minutes. Thariq Shihipar of Anthropic was the named speaker.

*Purpose.* Anthropic's description opened with this invitation: "See how Anthropic engineers actually use Claude Code day to day." The subject was the company's own internal practice with Claude Code, taught by having attendees reproduce it.

*Planned activity.* The workshop had two parts.

1. Attendees were to configure a real repo (a code repository) the way Anthropic does internally. The description named four elements of that configuration: project context files, custom commands, hooks, and subagents.
2. Attendees were then to run one task twice, "stock versus tuned". Stock meant Claude Code without that configuration, and tuned meant Claude Code with the four elements in place.

*Intended result.* The task stayed the same across both runs, and attendees were meant to see the difference between the two setups for themselves.

*Conference recordings.* Anthropic says that keynotes, demos, and conversations with the teams behind Claude were recorded at Code w/ Claude 2026 San Francisco and are ready to replay.